Amara is a freelance developer about to start work on a client's iPhone app. She wants Claude to launch it on a simulated phone that she can watch, and she is deciding what kind of session to open in Claude Desktop.

The live view she wants is the iOS Simulator pane in Claude Code Desktop, in public beta on macOS. To use it, Claude needs a Claude Desktop session that runs on her own Mac, and a local session is one example. The simulator runs on the Mac, using Apple's tooling from Xcode, so Claude has to be working on that machine. Amara opens the **Code** tab, starts a local session with the client's app as the project folder, and asks Claude to build the app and run it in the simulator.